A deputy head reviewing AI marking tools has two worries. Will the comments sound like something her staff would say to a pupil? And will the results come back in a consistent format?

Owen Morgan, CTO of Dolly, addressed both when explaining why his platform for UK teachers uses Claude. On tone, he said: “Claude consistently delivers the kind of clear, constructive feedback that teachers would write themselves.” He called it “encouraging, academically appropriate, and focused on helping students improve.”

On format, the relevant capability is structured outputs, meaning responses that follow a set format. “Claude’s accuracy in generating structured outputs surpassed that of other models in our evaluations,” Morgan said. That comparison comes from Dolly's own evaluations. Anthropic's Dolly case study said this reliability let teachers trust the system to format feedback consistently and extract key information from student work.